A build engineer trimming her CI setup considers switching off the isolation around the step that executes contributors' code. She wants to know whether the approval rules depend on it.

They do. In Anthropic's pr-review-crew quickstart, the check `review-crew / people` takes its approval count for low- and medium-risk changes from the crew's report. That report is written by the job that ran the pull request's code in the sandbox. For this reason the CI README says: "Keep the sandbox on." Critical areas are handled differently, since the count is two whenever GitHub's own list of changed files touches one. For low and medium changes the report is what decides: no approvals for a low-risk change with no finding a test proved, and one for medium risk or any proven finding.